**Updating the model ID to `claude-sonnet-5-6`: what goes with it**

Updating the model ID to `claude-sonnet-5-6` is paired with a check that Claude Sonnet 5.6 is supported by your platform, deployment, region, SDK, and any gateway in the path. Code that used to run without thinking needs a second change: adaptive thinking at `low` effort, together with a raised output limit (`max_tokens`). The relevant Messages API fields look like this:

```json
{"model": "claude-sonnet-5-6", "output_config": {"effort": "low"}}
```

Both steps apply to all starting models.